The CKEditor plugin for Claude is used through ordinary requests: a developer asks Claude for help with any CKEditor task, and the plugin guides the process. Its listing suggests four prompts for working with the CKEditor 5 rich-text editor:

- "Add CKEditor 5 to my React app"
- "Set up CKEditor with premium features in my Next.js project"
- "Configure the CKEditor toolbar with image upload and markdown support"
- "Troubleshoot my CKEditor integration — the editor isn't rendering"